Three library consortia license the same cataloguing assistant, and each reaches Claude through a different provider. The developer has been pasting one model name into every deployment and now wants a lookup that is correct for Claude Opus 5.5 everywhere.

Five of the seven platforms share the plain ID. The two Amazon Bedrock entries are the exceptions, and each has its own prefix. A Python table captures this:

```python
OPUS_5_5_IDS = {
    "Claude API": "claude-opus-5-5",
    "Microsoft Foundry": "claude-opus-5-5",
    "Claude Platform on AWS": "claude-opus-5-5",
    "Google Cloud (Google managed)": "claude-opus-5-5",
    "Google Cloud (Anthropic managed)": "claude-opus-5-5",
    "Amazon Bedrock": "anthropic.claude-opus-5-5",
    "Amazon Bedrock (bedrock-runtime)": "global.anthropic.claude-opus-5-5",
}
```

Running on AWS does not by itself call for a prefix. Claude Platform on AWS takes the unprefixed `claude-opus-5-5`, while Amazon Bedrock adds `anthropic.` and bedrock-runtime adds `global.anthropic.`.